A site reliability engineer keeps walking between meetings with her laptop half open so that long AI tasks keep running. She wonders which work really needs her own machine.

Ramp CTO Rahul Sengottuvelu described the same habit in Office Hours with Boris Cherny and said his setup had become increasingly background-heavy. Most of his sessions are information gathering, such as why memory is spiking on a service, and he fans out many of them to gather context. Local Claude Code is usually for hands-on programming, closer debugging, or when he needs more services or context on his computer.

He gave two reasons. Ramp has so many services, including databases and message queues, that running multiple instances of local dev quickly becomes a constraint. And in this conversation, which centered on Fable, he said he thinks the latest models require much less hand-holding.